Dmitri, a QA engineer at a furniture retailer, has typed out eight sample customer questions to test a prompt his team sends through the Claude API. He suspects eight is thin, but writing many more himself sounds like a lost week.

In a prompt evaluation workflow, these samples form the eval dataset, the inputs that stand in for what the prompt will handle in production. Real-world datasets might hold tens, hundreds, or even thousands of records. There are two ways to build one: assemble it by hand, as Dmitri has been doing, or use Claude to generate the records. He can therefore ask Claude to produce sample questions of the type his customers ask, and then run those through the prompt template and the grader, the step that scores each response.